**Checking whether a request ran in fast or standard mode**

To confirm which inference speed mode handled a call to the Claude Messages API (`POST /v1/messages`), read the response. A request that used the fast mode is marked `"fast"`, and one that used the standard mode is marked `"standard"`. Null is a permitted value too, so a comparison should allow for it. The marker sits among the billing and rate-limit fields of the Message, at `usage.speed`.